An engineer who founded a medical device company has just finished generating her first study protocol and wants a recap: what was made, where it is, and what must still happen before the study can begin.

The clinical-trial-protocol-skill in the anthropics/life-sciences repository closes its full workflow with a Final Summary that covers this. It lists the intervention name, its type (device or drug) and the indication. It gives the protocol details: design, sample size, endpoints and duration. It names all completed steps, gives the location of the final file, `waypoints/protocol_complete.md`, and lists the waypoint files, the saved outputs of each step, for reference. It also carries disclaimers that an FDA Pre-Sub (Pre-Submission meeting), biostatistician review and IRB approval are required. For a device like hers, the skill identifies that meeting as a Q-Submission.